# Runbook: taking Inference hooks file rules from trial to live

Use this runbook in a Claude Enterprise organization whose AI security server, the endpoint that gives Inference hooks allow or deny verdicts, has been trialing rules for file frames. File checks are in beta.

**1. Identify the trial style.** There are two:

- *Shadow trial.* Someone wrote down the old **Mode** and switched to shadow mode. Shadow mode has no files-only variant, so prompts and tool calls have not been blocked during the trial either.
- *Log-only trial.* **Mode** was left alone, and the server answered `allow` to every file frame while logging the verdict it would have given. Prompts and tool calls stayed enforced, but failed file frames counted toward the circuit breaker, whose trip halts prompt checks as well.

**2. Read the server's records.** Continue only if they look right.

**3. Go live.** After a shadow trial, return **Mode** to the value you wrote down. After a log-only trial, have the server send its real verdicts.

**4. Pause for about a minute** once you are enforcing. Setting changes in Inference hooks, such as toggling **Enforce verdicts** or changing a check switch, take about that long to reach every Anthropic server.

**5. Prove the deny.** In a claude.ai chat, upload one file your rules reject. Avoid plain text and code files, which might receive no file check. You should see the refusal, and the server's records should show the deny.

**6. If the upload succeeded,** go through **Recent errors**, the server's rules, **Enforce verdicts**, **Mode**, **Requests inspected (%)**, and **Who is inspected**.